People who use Claude without a paid plan can search every help article and put questions to Anthropic's AI support bot, Fin. They can also get assistance deleting their account, but only when the self-serve option is not available. The entry point for free Claude users is the "Get help" option, found after logging in to Claude.ai and clicking their name or initials in the lower left corner.